Someone who needs a launch post, a product announcement, a creator drop or a clearly disclosed commercial offer written in a Tumblr-native way can find a matching skill in the Claude marketplace on claude.com. It is part of the "Tumblr Posts Skills - Automations.app" plugin, whose listing describes 14 Agent Skills, and the skill for this writing is called tumblr-campaign-announcement.